Which device type and model a participant uses, what kind of network they are on and how good it is, which region they connect through, and which Zoom client version they run are all answered by usage metrics. Audio device information (Audio I/O) and camera information (Video I/O) complete the list of six, and the connection region is labeled Signaling Region. These come from Zoom's Quality of Service Subscription (QSS), as described in the partner-built Zoom plugin for Claude.